**Q: I assumed the point was to have Claude write the entire RFC in whatever format it likes. Why would I tell it that I'm doing part of the work, or bother supplying a template?**

Both moves improve the result in Claude Cowork. When you say which parts you will fill in, for example "I'll fill in the parts only I know," the labor splits sensibly: Claude takes care of structure and lookup, and your time goes to the actual judgment call. Supplying your RFC template settles the format. The output follows your sections and headings, so reviewers see the structure they expect. Put the template in the working folder and tell Claude to draft the proposal in it.